**Q: Is `foreach` the only way to drive Claude's tool runner in PHP? My endpoint echoes a single reply, so the loop feels like overkill.**

`runUntilDone()` replaces the loop when intermediate messages aren't needed. In the Claude PHP SDK, the tool runner (beta) executes the tools Claude requests, and this method returns the final message. Below, `$getWeather` and `$calculateSum` are `BetaRunnableTool` objects, each pairing a JSON schema definition with a closure that runs the tool:

```php
$client = new Client();
$runner = $client->beta->messages->toolRunner(
    maxTokens: 1024,
    messages: [
        ['role' => 'user', 'content' => "What's the weather like in Paris?"],
    ],
    model: Model::CLAUDE_OPUS_5_6,
    tools: [$getWeather, $calculateSum],
);

$finalMessage = $runner->runUntilDone();
foreach ($finalMessage->content as $block) {
    if ($block->type === 'text') {
        echo $block->text, "\n";
    }
}
```

The remaining `foreach` walks the final message's content blocks.